**Can I pull the files of an accepted plugin out of `content_hash`? And why is it blank on some of our records?**

No, the field never holds the content. On an `org_library_submission_resolved` activity in the Compliance API feed (`GET /v1/compliance/activities`), `content_hash` is a hex-encoded SHA-256 digest of the submitted version's archive, taken as it was submitted to the organization library. Blank values are normal. The digest is set only on a record whose `publish_completed` is true, which means publication had completed when the record was written. Even on such a record it may be empty, so your tooling shouldn't treat the hash as guaranteed for every published skill or plugin.